`thinking.display` is the Messages API setting that controls whether progress updates are shown, and the value that shows them is `"updates"`. Progress updates are short notes that select models, Claude Opus 5.5 among them, write between tool calls. The setting is in beta, so the request also sends the beta, as in these Python arguments to `client.beta.messages.create`:

```python
thinking={"type": "adaptive", "display": "updates"},
betas=["thinking-display-updates-2026-08-18"],
```

Managed Agents offers no counterpart. An agent has no `thinking` field, which leaves it without a display setting.